**New to this. My tracker has a today's-date formula in every row plus lots of OFFSET and INDIRECT, and Excel feels sluggish. What should I ask Claude for M365 to change?**

Two requests will help keep recalculation fast. First, ask Claude for M365 to put TODAY in a single cell and have every other cell that needs the date refer to that one cell. Second, ask it to use direct cell references in place of OFFSET and INDIRECT. Those two functions recalculate at each recalculation, which adds work for Excel.

A request could read: "Put TODAY in one cell and point the date columns to it, then replace OFFSET and INDIRECT with direct cell references." Ask for the same forms when Claude writes new formulas.